A schema reused from another part of a codebase might contain things that Claude structured outputs don't accept. Read the error text first: if it names a nonstandard keyword, delete that keyword. Strip out unsupported features too. For unsupported constraints, a schema transformation is available in most of the SDK helpers. The response that prompts this cleanup is a 400 error in which the Claude API rejects the schema.